**One compaction in the middle of a session accidentally went to a model without preserved thinking. Which of Claude's thinking blocks did that hurt?**

It hurt the kept thinking blocks that already existed when that compaction ran. In Claude API compaction (beta, `compact-2026-09-04`), a thinking block in a kept turn, one that follows the compaction block, stays valid only if every compaction request since it was produced ran on a model with preserved thinking. A later compaction on the right model doesn't repair that, because the rule covers all of them and not just the newest. Thinking produced after the stray compaction isn't penalized, since earlier compactions don't count against a block. To prevent a repeat, send each compaction request to the model the conversation uses, so a `claude-opus-5-6` conversation compacts on `claude-opus-5-6`.